**`request_too_large` (413) in the Claude API**

`request_too_large` is returned with HTTP 413 when a request exceeds the maximum allowed number of bytes. The ceiling depends on the endpoint. On the first-party Claude API the maximums are:

| Endpoint type | Maximum request size |
| --- | --- |
| Messages API | 128 MB |
| Token Counting API | 128 MB |
| Batch API | 256 MB |
| Files API | 500 MB |